**Why small bugs vanish from the review output**

Reports from an automated reviewer have grown shorter since the switch to Claude Sonnet 5, and the missing items are mostly low in severity. The model may be examining the code as closely as ever while turning fewer of its investigations into findings. A likely source is restraining language in the prompt, which this model might obey more strictly than its predecessors. Typical examples are "only report high-severity issues," "be conservative" and "don't nitpick."